Kenji shows a percentage in his accounting firm's internal client while a long reconciliation tool runs. His first draft divides the current number by the overall number every time, with no plan for an update that lacks an overall number.

In a Model Context Protocol (MCP) client using the Python MCP SDK, the progress callback is an async function with the parameters `progress: float`, `total: float | None` and `message: str | None`. Since `total` can be None, the callback should test for it before dividing and otherwise show only the raw `progress` value:

```python
async def print_progress_callback(
    progress: float, total: float | None, message: str | None
):
    if total is not None:
        percentage = (progress / total) * 100
        print(f"Progress: {progress}/{total} ({percentage:.1f}%)")
    else:
        print(f"Progress: {progress}")
```

Kenji passes it to `session.call_tool()` as `progress_callback`.